# Glossary for operators of self-hosted Claude Managed Agents

**`cma-with-repositories`.** The script that clones a session's repositories. If you build your own sandbox image, it must run this script before the worker. When a repository is absent, look first for a `session.error` event, which a failed clone produces and which names the cause. Suspect the image only if no error exists.

**`CMA_STORE__CREDENTIALS_ENCRYPTION_KEYS_RETIRING`.** One of two variables that an older release needs when it is redeployed after a key rotation and logs `sealed under a different encryption key`. For a redeploy, give it the new release's value, if there is one, and put the newest key in `CMA_STORE__CREDENTIALS_ENCRYPTION_KEY`. Both go in the `cma-server-keys` Secret on Kubernetes or the old `.env` on Docker Compose, followed by another start of the server.

**`reseal`.** The server command that encrypts secrets that are still unencrypted. On Docker Compose, run it from the new Compose directory:

```bash
docker compose up --build -d cma-server
docker compose exec cma-server sh -ec 'case "$(uname -m)" in x86_64) plat=linux_amd64 ;; aarch64) plat=linux_arm64 ;; esac; exec "/opt/cma-server/bin/$plat/cma-server" reseal -config /etc/cma-server/config.yaml'
```

**`tool_use_limit_reached_error`.** An error that ends a turn. One of its two causes is that the primary thread made 500 consecutive tool-calling replies with no worker or client answering in between, as when an agent calls only MCP tools. The number can't be changed. A `user.message` continues the session, and a client that sends it automatically needs a session budget to cap spending.

**Worker.** The process that runs tools such as `bash` and polls a session's environment. With none polling, Claude still replies, but the session waits without an error at the first call that needs a worker until one runs it. Memory stores that fail to mount also stall a session.